**Could I rewrite the newer Claude model's history somehow so the older model in my route keeps benefiting from its reasoning?**

Editing the history is not the lever here. When a conversation on the Claude API moves to an older model that cannot read the newer model's thinking blocks, the outcome is settled by routing, and you have two options.

If later turns depend on that reasoning, pin the conversation to the model that produced it and only pick a different model when a new conversation starts. If you need the older model on those turns, route to it and accept that they run without the newer reasoning; they will show `model_binding_mismatch` entries. In both cases, send the stored `messages` unchanged, thinking blocks included.